# Reference card: Linux host versus macOS host for the `ant` worker

Claude Managed Agents (beta) can run tool calls in a self-hosted sandbox served by the `ant` CLI's environment worker, a process that polls the work queue of a `self_hosted` environment. On the Claude API, the worker host can run Linux or macOS.

**Common to both systems**

- `/bin/bash` must exist at that exact path.
- Outbound HTTPS is the only network access the worker needs.
- `ANTHROPIC_ENVIRONMENT_KEY` and `ANTHROPIC_ENVIRONMENT_ID` (`env_...`) are exported before the worker starts.
- You need an existing agent and its ID, plus the `ant` CLI or an SDK on your own machine.
- The Claude API key is kept off the worker host, where tool calls could read it.
- The worker polls until stopped, and it falls back to the current directory when `--workdir` is omitted.

**Where they differ**

| | Linux | macOS |
|---|---|---|
| Working directory | `/workspace` | `~/workspace` |
| Reason | Anthropic's cloud sandboxes keep skills and repositories there | The root volume is read-only, so `mkdir` can't create `/workspace` |
| Create it | `sudo mkdir -p /workspace && sudo chown "$USER" /workspace` | `mkdir -p ~/workspace` |
| Start | `ant beta:worker poll --workdir /workspace` | `ant beta:worker poll --workdir ~/workspace` |

**Three extra points for macOS**

1. When the agent uses skills, its system prompt must contain the working directory's full path. Running `echo ~/workspace` prints the value to paste in.
2. The worker's bash tool uses the system Bash 3.2 at `/bin/bash`. Installing a newer Bash through Homebrew does not change which one it runs.
3. Memory stores work only after the macOS host has been prepared for them, so do that preparation first.